**Q: So if an OpenShell proposal gives a binary authenticated access to a host it has never been allowed to reach, a person has to sign off. Do I have that right?**

Yes. The OpenShell prover, which examines each proposed policy change, reports that case as `credential_reach_expansion`: the proposal grants a binary credentialed reach to a (host, port) it could not reach before. NVIDIA OpenShell's policy advisor guide (v0.1.2) treats new authenticated reach as a stated intent change, so the reviewer confirms whether the binary should be able to authenticate to that host at all. Any prover finding blocks auto-approval, which means the proposal goes to human review even under `auto` mode.